Refusal-fallback middleware ships inside the Anthropic SDK as an opt-in piece: until you register it, it doesn't run. Middleware is code that wraps each request and response. After registration, this one watches requests sent through `client.beta.messages` (the Python spelling). When Claude declines such a request with `stop_reason: "refusal"`, the middleware automatically sends it again to a fallback model. Streaming is the exception to keep in mind, because a streaming request can deliver the refusal to your code with no resend, even when a fallback model remains.